A quality assurance lead is reviewing a plan to add machine-written text to several products and asks where a person gets to catch mistakes. Cox Automotive uses one consistent answer across its Claude deployments in Amazon Bedrock. According to Anthropic's case study, its systems present the AI-generated content to the user for validation and acceptance, which provides an extra layer of oversight to ensure accuracy. This applies in all four use cases described: personalized emails and texts in VinSolutions CRM, used vehicle listing descriptions in Autotrader Private Seller Exchange, blog posts and landing pages from Dealer.com managed services, and dataset descriptions generated for internal data governance. Some products add their own checks; VinSolutions CRM, for example, verifies vehicle information against Cox Automotive's proprietary database.